**Q: I was going to call my Python MCP server `jira-tickets-v2`. That's fine, isn't it?**

Not under the convention in the Python guide of Anthropic's mcp-builder skill. The guide says Python MCP servers must follow the format `{service}_mcp`, lowercase with underscores, and its examples are `github_mcp`, `jira_mcp` and `stripe_mcp`.

It also sets four qualities for the name. It should be general (not tied to specific features), descriptive of the service or API being integrated, easy to infer from the task description, and without version numbers or dates. Your name uses hyphens, lacks the `_mcp` suffix, points at one feature and carries a version number. The matching name is `jira_mcp`:

```python
mcp = FastMCP("jira_mcp")
```